Marta teaches piano and has never written code, but for months she has carried around an idea for a small game about a cat collecting lost musical notes. She wants something she can open in a web browser and play from start to finish.

Video Game Studio, a plugin listed in the Claude marketplace on claude.com, is aimed at this goal. According to its listing, a user tells Claude a game idea and can play it minutes later. The listing describes the result as "a finished browser game with levels, sound and a real ending." Those three elements match what Marta pictures: stages for the cat to clear, audio, and a conclusion.

To try it, she opens the Video Game Studio page, selects "Add to Claude," and then tells Claude her idea about the cat and the notes.